**Where does litigation-legal put matter data? File names, please.**

The Litigation Counsel Plugin in Anthropic's claude-for-legal repository keeps the house practice profile in `CLAUDE.md` and the portfolio ledger in `matters/_log.yaml`, which has one entry per matter. Every matter also gets its own folder:

```
litigation-legal/
├── CLAUDE.md
└── matters/
    ├── _log.yaml
    └── [matter-slug]/
        ├── matter.md
        ├── history.md
        ├── chronology.md
        └── legal-hold-v[N].docx
```

Inside that folder, `matter.md` holds the matter's intake, theory and posture. `history.md` is the append-only event log, so corrections go in as new entries. `chronology.md` is an advocacy-facing timeline built on demand, and the `legal-hold-v[N].docx` files are hold notices for issue, refresh and release.